Working groups in the Model Context Protocol (MCP) project make binding decisions within their scope through three steps: lazy consensus, then a formal vote, then escalation to Core Maintainers. Each step is attempted before the next. Interest groups work differently, operating by rough consensus and producing non-binding output. An interest group that has adopted the WG Member tier, the level for sustained contributors with demonstrated expertise, may use the three steps for its internal decisions.